**Cleaning up finished runner VMs safely**

Some clouds cannot restrict a machine's delete permission to that one machine. On those clouds, finished Claude Code self-hosted runner VMs should be removed by something outside the runner. Where the restriction is enforceable and the start script removes the VM, scope each runner's right to its own VM and no other. Both rules accompany the self-hosted Agent Proxy, in public beta, along with a third: the orchestrator for on-demand runners gets an identity kept out of sessions' reach.